**Q: I work in corporate finance and someone pointed me to the Financial Modeling Suite example in the Claude Cookbook. What can it actually do?**

It provides four capabilities. The Financial Modeling Suite is an example custom skill in the notebook "Building custom Skills for Claude" (October 15, 2025). You upload it yourself, unlike Anthropic's pre-built Excel, PowerPoint and PDF skills. It covers:

- **DCF valuation**: complete discounted cash flow models.
- **Sensitivity analysis**: tests of how changing a variable affects the valuation.
- **Monte Carlo simulation**: risk modeling with probability distributions.
- **Scenario planning**: analysis of best, base and worst cases.

The notebook's own test exercises the first two, asking for a DCF model of a sample company called TechCorp with a sensitivity analysis on WACC and terminal growth.